At least 128 bits of cryptographically secure entropy, plus a bounded lifetime, is the recommended standard for a state handle minted by an MCP server that has no authentication. Without auth, presenting the handle string is what gives access to the state it names, so the handle works as a bearer token. Authenticated servers instead validate `(handle, auth_context)` on each call. Both recommendations belong to the non-normative guidance of SEP-2567, the Model Context Protocol proposal created on 2026-03-11.